Being unable to search past records is not the same as a defect being new. The claude-for-manufacturing plugin keeps the two apart when `root-cause-capa` hands a supplier-caused flag to `supplier-quote-request`. In the unsearchable case the consumer degrades, meaning it carries on while saying that history could not be searched, and it must never treat the case as a first occurrence. The situation is signaled when the `recurrence` field holds `no_searchable_history`.